**As far as I know, the Anthropic Java SDK has no generally available methods for analytics, spend limits or RBAC. Has that changed?**

It changed with version 3.4.0. On 2026-11-02, that release of the Anthropic Java SDK added generally available (GA) methods for all three areas: analytics, spend limits and RBAC (role-based access control). Upgrade to 3.4.0 or later to call them.

The release carried two more additions that may affect your code. It added a pair of session error types, `tool_use_limit_reached_error` and `compaction_limit_reached_error`, so any logic that switches on session error types has two new values to consider. It also added the `user_profile_id` field to External Keys and to Workspaces.